"Do these samples actually reach the model, or are they only notes for us?" asked a developer reviewing a colleague's change to a recording studio's scheduling bot. The change added three sample inputs to a session-booking tool used with Claude Sonnet 5.6.

They do reach it. When a tool definition has `input_examples`, an optional array of sample input objects, the Claude API places them in the prompt alongside the tool's schema. Claude sees them as concrete patterns of well-formed tool calls, which indicate when to include optional parameters, what formats to use and how to structure complex inputs.

The team therefore picks samples that each teach something: one booking with the optional engineer field and one without, a start time in the expected format, and a nested equipment list. Each sample has to be valid against the tool's `input_schema`.